**Q: I'm an admin for Claude Tag. How do I limit which Slack channels are able to reach one of our systems?**

The feature for that is called federated agent access. In Claude Tag, admins use it to choose which Slack channels can reach a given system. Claude Tag supports Workload Authorization Grant (WAG), an open standard built on OAuth under which each agent gets its own short-lived credential from its platform and exchanges it with a system's authorization server for an access token. WAG was available in Claude Tag as a public beta as of December 8, 2026, and Anthropic pointed people to the Claude Tag docs to get started.